**Why does the build-connector skill treat Zapier costs as something that can go wrong?**

Zapier charges per task, so a connection that runs through it can produce a monthly bill the owner never expected. The build-connector skill in Anthropic's Small Business plugin lists this as the "surprise Zapier bill" gotcha. In the skill's words, "An owner who discovers a USD 70 monthly charge blames the integration, and they are right to." The skill sides with the owner here: finding an unexpected recurring charge after the fact is a fair reason to fault the integration, which is why it has Claude raise the cost before the owner runs into it.